**Effort on the Claude API: the setting and its five levels**

Effort is the Claude API setting that decides how many tokens Claude spends on a response. It travels inside the `output_config` parameter of a Messages API request, as an object with a single key in the simplest case. In the Python SDK, a request to Claude Opus 5.6 at the `high` level looks like this:

```python
client = anthropic.Anthropic()

prompt = "Should a team of 6 engineers split its monolith into microservices?"

response = client.messages.create(
    model="claude-opus-5-6",
    max_tokens=16000,
    output_config={"effort": "high"},
    messages=[{"role": "user", "content": prompt}],
)
```

Five level names exist. Ordered from the lowest to the highest, they are `low`, `medium`, `high`, `xhigh` and `max`.

Two cautions go with that list. The first is calibration: each Claude model is calibrated differently for the levels, so token counts measured at `medium` on one model describe that model and should not be carried over to another. The second is availability: the set of levels differs by model, and `max` and `xhigh` are not supported everywhere. Anthropic's Effort documentation has a list of the models that accept those two levels.

Because of these differences, the recommended practice is an effort sweep, meaning the same prompt sent once at every level the model supports, with tokens and time compared across the calls. A sweep is called for when a team adopts a model and when it tunes a route in its application. It should run on real requests from the app, and someone should read the answers as well as the counts.